**`/stop` and ending a cross-session exchange**

The `/stop` command ends a Claude Code background session: attach to the session, then run it.

```text
/stop
```

This matters for cross-session messaging, the feature that lets sessions send text to each other. Two sessions on the same machine can keep answering each other without a prompt, and each delivered message counts toward usage. Ending either session stops the exchange. The other option is to stop one of the sessions from receiving messages, which the `crossSessionInbound` setting does when its value is `refuse`.